Kubernetes and Docker Compose, two ways of deploying self-hosted Claude Managed Agents, take extra capacity for dynamic workflows (beta) in different places. On Kubernetes, CPU and memory are values in the server values file: `requests.cpu` and `limits.memory`, both under `server.resources`. On Docker Compose, you give the host itself the capacity. The target is the same either way when runs often near 128 concurrent workflow agents: 4 vCPUs and 8 GiB per server, with another 1 GiB for Files API use.